An ID that begins with `memstore_` identifies a memory store, the workspace-scoped container that holds agent memories in Claude Managed Agents. To fetch that store through the Claude API's beta Retrieve a Memory Store endpoint, the caller places the ID string in the URL path, directly after `/v1/memory_stores/`. That position is the endpoint's only path parameter, and its name is `memory_store_id`.